Before dawn each day, a bakery's script reads wholesale order emails with Claude and builds the baking list. Some mornings the list is late, and the owner's nephew, who maintains the script, has no record of what the client library was doing.

The Anthropic Python SDK has built-in logging that an environment variable turns on. Setting `ANTHROPIC_LOG` to `debug` or `info` enables it, and the output goes through Python's standard `logging` module. Because the switch is in the environment, he can add it to the command that the scheduler runs:

```bash
ANTHROPIC_LOG=debug python build_baking_list.py
```

Writing `ANTHROPIC_LOG=info` on that line selects the other value. The script's calls to `client.messages.create` stay as they are, with no logging wrapper added around them.